**Code systems in the `fhir-developer` sample resources**

A coded value in the FHIR R4 samples of the `fhir-developer` skill pairs a `system` URL, which identifies the vocabulary, with a `code` from that vocabulary. Some also carry a readable `display`. The skill ships in Anthropic's experimental Claude for Healthcare plugin, which is not validated for clinical use, and the samples are in its file `references/resource-examples.md`.

Clinical content draws on several vocabularies. The vital-signs Observation identifies systolic blood pressure as LOINC `8480-6` under `http://loinc.org`. Its measured value has the unit `mmHg`, coded as `mm[Hg]` under `http://unitsofmeasure.org`. The Condition sample records Diabetes mellitus as SNOMED CT `73211009` under `http://snomed.info/sct`. The MedicationRequest sample names its drug with RxNorm under `http://www.nlm.nih.gov/research/umls/rxnorm`, and it keeps dosing apart in a `dosageInstruction` array made of `text`, `timing.repeat` (`frequency`, `period`, `periodUnit`) and `doseAndRate` with a `doseQuantity`.

Status, class and security codes come from systems under `terminology.hl7.org`. The Condition's `clinicalStatus` is `active` from `http://terminology.hl7.org/CodeSystem/condition-clinical`, and its `verificationStatus` is `confirmed` from `http://terminology.hl7.org/CodeSystem/condition-ver-status`. The sample CapabilityStatement declares its security service as `SMART-on-FHIR` from `http://terminology.hl7.org/CodeSystem/restful-security-service`, next to an extension, `http://fhir-registry.smarthealthit.org/StructureDefinition/oauth-uris`, that holds the `authorize` and `token` endpoints as `valueUri`.

Most of these codes sit inside a `coding` array, as in this Condition element:

```json
"code": {"coding": [{"system": "http://snomed.info/sct", "code": "73211009", "display": "Diabetes mellitus"}]}
```

Encounter's required `class` is different. The reference notes that it uses a Coding directly and not a CodeableConcept, so there is no `coding` wrapper:

```json
"class": {"system": "http://terminology.hl7.org/CodeSystem/v3-ActCode", "code": "AMB", "display": "ambulatory"}
```